**What is Claude for Manufacturing, in a nutshell?**

Claude for Manufacturing is a plugin that Anthropic launched on November 12, 2026. It bundles 17 skills and four connectors so that manufacturers can draft quotes, quality reports and supplier requests from the systems they already run. Its skills span a wide stretch of the business, from pricing a new job at the front end to diagnosing a stopped machine on the floor. An estimator, for instance, can have Claude read a customer's request, compare costs on similar jobs and draft the quote. Anthropic built the plugin so that the person responsible can review and approve the work before it reaches a customer or supplier.